Some gaps in a customer inquiry can only be closed by the customer, while others can often be settled in-house within minutes. When nobody stated a value, the fix is a question to the customer and the wait is a reply. When two sources give different values, the fix is a decision, usually the estimator's, sometimes made after asking. The customer-inquiry-intake skill in Anthropic's Claude for Manufacturing plugin labels the first case missing and the second ambiguous.